Diego's security team already got notices when an external key failed. He then sent an update listing only the recovery event, expecting it to be added, and the failure notices stopped.

On a Claude API organization webhook endpoint (beta, header `anthropic-beta: webhooks-2026-10-07`), `enabled_events` replaces the entire set of delivered event types. It does not append. To keep the old type and gain the new one, Diego sends both to `POST /v1/organizations/webhooks/{webhook_endpoint_id}`:

```json
{"enabled_events": ["external_key.failed", "external_key.recovered"]}
```

The opposite mistake is also possible. An empty list does not clear the subscriptions; it leaves the set unchanged. If Diego ever wants deliveries to stop entirely, he sets `state` to `"disabled"`, and events that occur during that time are never delivered.